A mobile developer's disk is crowded with Git worktrees left over from dozens of Code sessions in Claude Desktop on third-party (3P). She has been removing them one at a time in a terminal and wants to keep the conversations for reference.

The **Storage** window, which requires Claude Desktop 3.6556.1 or later, covers this. She enters `/storage` in the message box in the Code tab and selects sessions in a list. The app removes their Git worktrees, including files that Git ignores, while the sessions and their conversations stay.

Some worktrees never appear: the list leaves out those that the app can't safely remove and those of sessions that are running or open. If a selected worktree has uncommitted changes, the app asks her to confirm, and then those changes are lost. The removal can't be undone, so she checks for uncommitted work and ignored files before confirming.